**Q: Code Mode complains about an "API key helper." Which settings do I clear in Claude Code?**

The reason `it doesn't work with an API key helper` means Claude Code started without Code Mode, its experimental feature in which Claude writes JavaScript that makes several tool calls in one step. Despite the wording, the fix covers more than the helper itself. Remove all of these:

- `apiKeyHelper`
- `ANTHROPIC_AUTH_TOKEN`
- any `Authorization` header in `ANTHROPIC_CUSTOM_HEADERS`
- any `X-Api-Key` header in `ANTHROPIC_CUSTOM_HEADERS`

After that, authenticate another way: either sign in or set `ANTHROPIC_API_KEY`. Start a new session to pick up the change, and check `/status` if the unavailable line appears again.